**Why an approval handler can wait forever**

An approval handler that acts only on `session.status_idle` can be left waiting in some Claude Managed Agents sessions, since that event is not guaranteed to appear there. In those sessions of the beta product, the agent can stay busy during a pending confirmation, and a newly allowed call may begin ahead of an older one that is unanswered. The fix is to reply using the ID on the tool-use event at the moment it shows up. This behavior belongs to sessions with async tools.